`$.session.authorize()` is a call available to mods in Claude Code, and version 2.1.333 (November 30, 2026) improved how its handles last. A handle for a saved claude.ai sign-in was made to keep working after that sign-in refreshes. The improvement was described specifically for saved claude.ai sign-ins.

```js
$.session.authorize()
```